An extra 3.5 points of accuracy for about 3.5 times the spend: that was the trade on Anthropic's internal agentic-coding benchmark when the baseline was Claude Opus 5.5 working alone at its default `medium` effort. The costlier configuration reached 90.1% for $2.92 USD per attempt. It ran Claude Opus 5.5 at `high` effort as the executor, the model carrying out the task, with Claude Fable 5.1 as the advisor it could consult.